A podcast producer who records interviews over Zoom is piping the call's sound to an outside speech-to-text service. She finds numbers like `codec: 1` in sample code and cannot tell what format they request.

In the RTMS examples of the partner-built Zoom plugin for Claude, external transcription is set up on the `@zoom/rtms` client with `setAudioParams`, and each number is a code for an option:

```javascript
client.setAudioParams({
  codec: 1,          // L16 (PCM)
  sampleRate: 1,     // 16kHz
  channel: 1         // Mono
});
```

So `codec: 1` selects L16 (PCM) audio, `sampleRate: 1` means 16kHz rather than one hertz, and `channel: 1` means mono. The AssemblyAI and local Whisper examples use exactly these three settings. The Deepgram example adds a fourth, `dataOpt: 1`, which asks for the mixed stream. All three examples make the call after `new rtms.Client()` and before `client.join(payload)`.